**Startup failure names the cluster DNS address, not the node cache**

*GKE, self-hosted Claude Managed Agents, `closed` egress. The refusal log shows our cluster DNS IP rather than `169.254.20.10`, so NodeLocal DNSCache can't be to blame, can it?*

It can. NodeLocal DNSCache can also answer at the cluster DNS address, so the logged IP doesn't rule it out. When the address that a sandbox can still reach belongs to a DNS server on the node, turn that server off. That means NodeLocal DNSCache in your case, or LocalDNS for anyone on Azure Kubernetes Service (AKS).

Afterward, update any `gke.dns` value in `cma-values.yaml` so that it matches the cluster's new DNS setup. For example, a file that sets `dns: nodeLocalCache` under `gke` needs changing once the cache is off.